**Q: I'm new to this, and literature reviews eat up my week. Has any drug company reported hooking Claude up to PubMed to speed them along?**

One has. A medicines company quoted on Anthropic's Claude for Life Science Teams page said it connects Claude to trusted resources such as PubMed through MCP, the mechanism it uses to link Claude with those resources. By its account, this is "accelerating literature reviews that once took days." The company said the result frees its teams to focus on advancing the science and technology that help bring life-transforming medicines to patients in need. It explained its motive as urgency: patients are waiting for new medicines, so it is using Claude to enhance productivity across the company.